Connectors such as Slack and Google Drive help Claude when it builds an artifact, meaning a doc or similar item created from a chat. With these connectors added, Claude can fill in the gaps as it turns a user's notes into a doc for the team. A typical case is a set of notes for next week that Claude shapes into an editable team doc.